**Q: Which Claude models at Thomson Reuters? One or several?**

Several. Anthropic's case study says Thomson Reuters strategically deployed different Claude models across its product suite: Claude 3 Haiku handled rapid processing, and Claude 3.5 Sonnet handled more complex analysis. The company also implemented prompt caching, a Claude feature, for efficient processing. CTO Joel Hron put it this way: "We've been able to leverage a number of Claude's features, such as prompt caching, for features we've been deploying."